Tool selection in Claude Code is handled by Claude, which chooses based on the prompt and on what it learns along the way. Given the request "fix the failing tests," Claude might proceed like this:

1. Run the test suite to see what is failing.
2. Read the error output.
3. Search for the relevant source files.
4. Read those files to understand the code.
5. Edit the files to fix the issue.
6. Run the tests again to verify.